**Q: Our team's API key belongs to its own workspace, not Default. I copied a trace URL with `default` in the path. Is that right for us?**

Not for your key. The trace of a Claude Managed Agents session lives at this address, shown as a Python f-string over the object returned by `client.beta.sessions.create`:

```python
print(f"Trace: https://platform.claude.com/workspaces/default/agents/sessions/{session.id}")
```

The `default` segment is correct only when the API key is in the Default workspace. Since yours is in a different one, replace `default` with your workspace ID and leave the rest of the path unchanged:

```python
print(f"Trace: https://platform.claude.com/workspaces/{workspace_id}/agents/sessions/{session.id}")
```

Here `workspace_id` is your own variable holding that ID.